For a story on office life, a business reporter needed a figure showing how many American workers use AI on the job and whether that share was growing. The September 2025 Anthropic Economic Index supplies both numbers. It found that in the U.S., 40 percent of employees reported using AI at work, up from 20 percent in 2023, so the share had doubled. When he wrote the sentence, the reporter kept three details attached to it. The figures cover the U.S., they reflect what employees report about their own use, and the finding belongs to Anthropic's September 2025 index. Anthropic cited the same numbers in its April 30, 2026 article "Building AI agents for the enterprise."